Two different things can derail a request to have a connector reviewed: one undoes a request already made, and the other prevents a request from being submitted in the Claude Console. An OAuth app change that starts an app review does the undoing. A Console organization's data setting (zero data retention, HIPAA readiness and a customer-managed encryption key are examples) does the preventing. Both cases belong to sign-up from your connector, the beta Signing in with Claude feature whose dialog box offers **Continue with Claude** when someone adds your connector.